**Q: I've run the attack surface analysis from the Claude Security plugin. Am I right that it covers the same ground as a vulnerability scan, so I can skip the scan?**

No, it is not a substitute. The attack surface analysis in the Claude Security plugin for Claude Code does not hunt for vulnerabilities, so it does not replace a Claude Security scan. It follows the method described in Anthropic's research post "Using Claude to reduce the attack surface of code", and it applies that method by reading your code. The method in the post also includes checks that build and run the code, and the plugin's analysis leaves those checks out. If you want vulnerabilities hunted down, you still need to run a scan.